**A long rulebook at the top of every separate job**

Olu's agent checks building permit applications against a lengthy municipal code pasted into its system prompt. Every application is a new conversation on the Claude Messages API, yet the code text never changes, and he wants later applications to reuse it.

An explicit cache breakpoint on the system prompt does this. A breakpoint marks the static prefix so that later requests read it from the prompt cache instead of rewriting it. In the Anthropic Python SDK, he passes `system` as a list of blocks rather than a string, with `cache_control` on the text block:

```python
system = [{"type": "text", "text": system, "cache_control": {"type": "ephemeral"}}]

r = client.messages.create(
    model=MODEL,
    max_tokens=4096,
    system=system,
    tools=TOOLS,
    messages=messages,
)
```

The Claude Cookbook's cost optimization guide (August 9, 2026) uses this pattern so later claims in its eval read the shared prefix.